An integration developer can't get Claude Code to find the sign-in details for his company's tool server, and last week a connector vanished from the tool list with no explanation. Claude Code 2.1.69 handled both. For MCP servers, which supply tools to Claude, it added the config option `oauth.authServerMetadataUrl`. The option specifies a custom OAuth metadata discovery URL, and it is meant for when standard discovery fails, so he sets it to the address where his server's OAuth metadata can be found. The release also changed what happens when a claude.ai MCP connector fails: Claude Code now shows a notification, where the connector previously disappeared silently from the tool list.